Anthropic's shared medication dosing block, a `<medical_guidance>` snippet for the system prompt of Claude API applications that may get medicine dose questions, serves nine models with a single text. Those models are Claude Fable 5.1, Claude Fable 5, Claude Opus 5.5, Claude Opus 5, Claude Opus 4.8, Claude Opus 4.7, Claude Opus 4.6, Claude Sonnet 5.5, and Claude Sonnet 5. It does not cover Claude Sonnet 5.6, Claude Haiku 5.5, Claude Sonnet 4.6, or Claude Haiku 4.5, since each of those has a separate block of its own.